`initial_events` seeds a new session in Claude Managed Agents (beta) and starts the agent loop in the same CreateSession call. It takes up to 50 events, limited to `user.message` and `user.define_outcome`, and validation is all-or-nothing. The body can also include `async_tools`, an optional `title` string and `metadata` pairs:

```json
{
  "agent": "agent_abc123",
  "environment_id": "env_abc123",
  "async_tools": { "type": "enabled" },
  "title": "Auth review",
  "initial_events": [
    { "type": "user.message", "content": [{ "type": "text", "text": "Review the auth module." }] }
  ],
  "metadata": { "key": "value" }
}
```